Tool results appear in two forms in the sample report: the multi-line Python file returned by `Read` sits in a code block beneath `**Result:**`, while one-line outcomes are written inline after an arrow. The `Edit` turn, whose token counts are sample data, finishes like this:

```markdown
**→** File successfully edited. The debug print statement has been removed.

*Token usage: 300 input, 50 output*
```

Every turn closes with such an italic token line. Before each result stand a `### 🔧` heading carrying the backticked tool name and a JSON block of parameters. These conventions are shown in `sample-turns-expected-output.md`, the claude-code-action test fixture for the "Claude Code Report".